**Checking daily active users of the unified experience**

To see how many members use the new unified Claude experience each day, an admin of a Claude Team organization goes to the analytics dashboard. The admin needs to be able to view analytics. The experience, which merges chat and Cowork into one conversation, has its daily active users shown on a dedicated page listed under Apps and named Chat and Cowork unified.